# How to get a missing /ship command back in Claude Code

`/ship` is the Claude Code command that opens a pull request and keeps working on it. It is unavailable in your session if the `/` menu doesn't list it, if typing it launches `/code-review`, or if you get `Unknown command: /ship`. In a cloud session, skip the steps below and run `/ship` from the Claude Code CLI in your local clone.

On your own machine:

1. **Update.** Run this in your shell, then quit and start `claude` again. In VS Code or the Desktop app, update the extension or the app and open a new session.

   ```bash
   claude update
   ```

2. **Restart once more** if `/ship` still isn't there. A new feature can take a second start to show.
3. **Inspect your settings.** Outside the Desktop app, `/status` has a `Setting sources` line that lists the settings that loaded. Remove `disableBundledSkills` and any `ship-local` entry under `skillOverrides` from each of your own settings files. Ask your administrator about managed settings.
4. **Check whether the session skips feature-flag fetching.** On a third-party provider or in a Claude apps gateway session, `/ship` needs Claude Code v2.1.331 or later. In any other session, unset variables that turn fetching off, such as `DISABLE_TELEMETRY`.
5. **Look for `CLAUDE_CODE_DISABLE_SHIP`**, either in your shell or under `env` in a settings file. Unset it, then quit and start `claude` again. The variable itself requires v2.1.331 or later.
6. **Check the plugin.** In a terminal session, run `/plugin` and turn on **Ship** in the **Built-in** tab if it's off.